An auction house's lot-description tool waits for each complete reply without streaming. One morning a call to `/v1/messages` returns HTTP `402` with `linked_organization_billing_unavailable`, and the developer searches the body for a hint about when it failed.

In Claude Platform OAuth linked billing (beta), where the customer's Claude organization pays for the app's requests, this code covers two moments. Before a reply starts, it means Anthropic can't bill the organization, for example because it's suspended, and the response gives no reason. After Claude has started a reply, the usual cause is credit running out, though a suspension can cut a reply too.

A non-streamed request gets the same `402` either way, so send the auction house both instructions. It should check its Claude account and billing status with Anthropic, and it should buy credits at https://platform.claude.com/spending/billing.